**Alerting on a declined EFS application**

*I want an alert that fires when Anthropic turns down a customer who applied directly for Enterprise Frontier Safeguards (EFS). Which field in the user profile do I watch?*

Don't build the alert on the Claude API response alone. For customers who apply to Anthropic, the retrieved user profile might not show a decline. Scheduled retrieval does tell you about success, because `storage`, `cmek` and `human_review_exemption` turn `active` after approval and the customer's acceptance of the EFS terms. To learn about a decline, ask the customer where their application stands.